**Event's on the feed, inclusion proof says 404. Missing from the log?**

Most likely it is a timing gap. In the Access Transparency transparency log (beta), an inclusion proof shows that an event sits at its position under a checkpoint, the short signed statement that commits to all entries so far. The Activity Feed can serve an event moments before a checkpoint covering its position is published, and a proof request made in that gap returns `404`. A covering checkpoint follows shortly, so wait briefly and ask again. The case that deserves escalation is a proof that remains unavailable a day later.